Priya runs IT for a logistics firm on a Claude Enterprise plan. She wants one model switched off for Claude Code users and wants junior staff kept to lower effort levels, but she has no time to push configuration files to three hundred laptops.

Because her members sign in through claude.ai, she can do both from the organization's admin settings and deploy nothing. The same holds for members who sign in through the Anthropic API. Organization model restrictions disable individual models, and the restriction is enforced server-side. Organization effort limits cap the effort level for each role, which covers her junior staff.

There is one gap. Sessions on Amazon Bedrock, Google Cloud's Agent Platform, Microsoft Foundry, or Claude Platform on AWS are outside the reach of these admin controls. A team on one of those providers needs managed settings instead.